# Decision guide: which module of "Claude on Google Cloud" fits your question?

Claude Academy's course "Claude on Google Cloud" teaches the use of Claude through Google Cloud's Vertex AI. This guide matches four common needs to the modules that address them.

**You have not yet sent a request to Claude on Vertex AI.** Start with "Accessing Claude with the API". It covers accessing the API, Vertex AI setup and making a request, and then moves on to multi-turn conversations, system prompts, temperature, response streaming, controlling model output and structured data.

**You have a prompt and want to measure it.** The module to open is "Prompt evaluation". It walks through a typical eval (evaluation) workflow, generating test datasets and running the eval. Two kinds of grading get a lesson each: model-based grading and code-based grading.

**You want to improve the wording of a prompt.** "Prompt engineering techniques" teaches four techniques: being clear and direct, being specific, structuring a prompt with XML tags, and providing examples.

**You are building retrieval.** Go to "Retrieval Augmented Generation", abbreviated RAG. Its lessons treat text chunking strategies, text embeddings, the full RAG flow and how to implement it, BM25 lexical search, a multi-index RAG pipeline, reranking results and contextual retrieval.

Two of these modules have prompts as their subject and are easy to mix up. Test datasets and grading belong to "Prompt evaluation", while XML tags and examples belong to "Prompt engineering techniques". The evaluation module is listed first of the two.